Developers who want an agent to do more than one well-crafted prompt allows can add the tool integrations offered for Claude in Microsoft Foundry hosted on Azure. An on-demand webinar on claude.com walks through this by constructing workflows from scratch and concentrating on the most important setup decisions. The webinar is titled "Claude in Microsoft Foundry: Tool Integrations in Practice."